**Helm complains about a conflict on `.spec.replicas` when I upgrade self-hosted Claude Managed Agents. Is it OK to force it?**

Yes, provided that `.spec.replicas` is the only field in conflict. Run the same command again with `--force-conflicts` added.

The conflict arises because something other than Helm was the last to change the number of replicas. Read Helm's error in full before you add the flag: this fix covers the case where the replica count alone is reported, and it isn't stated to apply when other fields are listed too.